**Q: I dropped a few `println()` calls into my Kotlin MCP server for debugging and now it's broken. It runs over STDIO. What did I do?**

The `println()` calls are the likely cause. Kotlin's `println()` writes to standard output (stdout) by default, and in a STDIO-based Model Context Protocol (MCP) server, anything written to stdout corrupts the JSON-RPC messages and breaks the server. A Kotlin server on the STDIO transport must never use `println()`.

Remove those calls and send your debug output through a logging library that writes to stderr or to files. The restriction is specific to STDIO: an HTTP-based MCP server can log to standard output, since that output doesn't interfere with HTTP responses.